The final quiz of "AI Fluency for students" is listed on Claude Academy with a duration of 6 minutes. That figure covers the course quiz itself, which has 8 questions, and not the course as a whole. A learner deciding when to take the quiz can use the 6-minute listing as a guide to how much time to set aside.